Active is one of three states that a feature of the Model Context Protocol (MCP) specification can hold; the other two are Deprecated and Removed. A feature occupies exactly one of these states. An Active feature is part of the Current specification revision, and implementers are expected to build it according to the feature's normative requirements.